Choosing "allow more" on a permission prompt in Claude Code's VS Code extension used to require a click in some places. Version 2.1.334 gave that answer a keyboard shortcut there, so the user can respond from the keyboard. On macOS the key combination is Cmd+Shift+Enter, and on other systems it is Ctrl+Shift+Enter.